**Forwarding that persists through a proxied Claude Desktop connection**

Forwarding can still happen in a Claude Desktop SSH setup even though Desktop turns forwarding settings off on its connection to the remote machine. One cause is a separate `ssh` program launched as part of the route: it signs in to a host and can apply the forwarding that the user's SSH config defines for that host. This is the case of a `ProxyCommand` that runs `ssh`. The fix is to take those settings out of the config for the host that the proxy's `ssh` signs in to.